Four steps bring your own certificate authority into a Docker Compose install of self-hosted Claude Managed Agents whose `.env` lacks `SSL_CERT_FILE`:

1. Put the authority's certificate, `ca.pem`, next to `docker-compose.yml` and run `chmod go+r ca.pem`.
2. Uncomment the `/etc/cma-server/ca.pem` mount in `docker-compose.yml`, repeating it under `volumes:` if the `cma-server` service has its own list.
3. Add `SSL_CERT_FILE=/etc/cma-server/ca.pem` to `.env`.
4. Open a terminal without `ANTHROPIC_`, `CMA_`, `SSL_CERT_`, or proxy variables. Keeping the `COMPOSE_FILE` value or `-f` options that launched the stack, run `docker compose up -d --force-recreate cma-server`.